Dana runs payroll for a US company whose first employee abroad starts soon, and she is unsure what she must have ready to pay that person.

Under the international-expansion skill in Anthropic's employment-legal plugin, Finance/Payroll has three tasks before the first paycheck. It identifies a local payroll provider, or confirms that the EOR (employer of record) handles payroll, including local social contributions. It budgets mandatory employer contributions. If the company uses its own entity, it also sets up local banking.

Dana can expect specific questions from legal. Has a local payroll provider been identified? What are the mandatory employer contributions in the country for pension, social insurance and healthcare, and are they budgeted in the comp model? How will equity grants be administered for employees there, and has anyone modeled the employer-side tax withholding obligations at vesting?